Two to four pages is the length of the postmortem PDF in Anthropic's "Ship Your First Managed Agent" workshop, and it is meant to be made fast. A single script is written and run, and it is revised only when it throws an error. Converting the PDF to images to look it over is ruled out. The title and long table cells are wrapped so that all content stays within the margins. These build rules belong to the postmortem-report skill.